**Limits of `OTEL_LOG_ASSISTANT_RESPONSES` in Claude Desktop on 3P**

`OTEL_LOG_ASSISTANT_RESPONSES` set to `0` redacts model response text in the telemetry export of Claude Desktop on third-party (3P), but it doesn't redact other text that Claude writes. With `toolDetails` listed in `otlpContentCapture`, the key that selects exported content, a `tool_result` event holds the input that Claude wrote for the tool, whole or in part. Some of Claude's text also reaches the OpenTelemetry collector as a prompt in a `user_prompt` event. One example is a message that Claude sends from one Code session to another.